**Redaction of bash tool output**

Redaction is the removal of credentials and other secrets from command output. In an application that uses Claude's bash tool on the Claude API, it belongs between two steps: after the command has run in the application's shell session, and before the output goes back to Claude in a `tool_result` block. It is one of the security controls to add beyond isolating the session in a container or virtual machine.